Passing tests alone doesn't satisfy the tech lead of a hotel booking application. He worries about broken screens, new security holes and mistakes that no test anticipates.

Anthropic's guide "How to prepare for AI-driven code modernization projects" lists other conditions for the certificate, the set of conditions that every modernization change must meet. Independent adversarial reviews by Claude, each in a fresh context window, find no blocking issues. For user interfaces, Claude-driven computer use finds no regressions. Static analysis and security scans show no new findings. For compiled targets, the build is clean and type checks pass.

Which ones he picks depends on the target, the end state of the modernization. His booking screens make the computer use condition relevant, and the build condition applies only if the target is compiled. The guide says to pick conditions that give the strongest cumulative evidence of correctness.